**Q: My Claude Code skill seems to give better answers, but I suspect it's slower and uses more tokens. Can I get numbers to decide if it's worth keeping?**

The skill-creator plugin produces exactly that comparison. As part of its evaluation loop, it aggregates three measures, pass rate, time and tokens, for runs made with the skill versus runs made without it, and saves them to `benchmark.json`. With both sides in one file, you can set the improvement in pass rate against the extra tokens and time the skill adds. Install the plugin at the Claude Code prompt with `/plugin install skill-creator@claude-plugins-official`, then ask Claude to evaluate your skill with skill-creator.